# Configuration review: settings carried over from another Claude Desktop deployment

An administrator setting up Claude Desktop for Claude for Government submits a configuration profile (the settings deployed to managed devices) adapted from a different Claude Desktop deployment. The draft includes these two keys:

```
deploymentOrganizationUuid
chatSessionRetentionDays
```

**Comment 1: remove `deploymentOrganizationUuid`.** In other deployments this key separates local data by organization. It does not apply to Claude for Government. Here, history belongs to the operating system account in use on the device and is not divided by organization or tenant. Someone moved to a different organization, or signing in to a second tenant from the same OS account, still sees the same conversations and projects.

**Comment 2: remove `chatSessionRetentionDays`.** Session retention keys like this one belong to other Claude Desktop deployments and do not apply to Claude for Government, so they should be left out of the profile. The Config page in the admin portal has no setting for automatically deleting idle conversations either. Cleanup is in users' hands: they can delete inactive chats and Cowork tasks in bulk.

**Comment 3: check the assumption about Allowed network hosts.** The author's note assumes that an entry in **Allowed network hosts** on the Config page is matched against the address a host resolves to. Entries in this egress allowlist match by name, not by resolved address. The note also needs to account for redirects. In Chat and Cowork, each web page fetch is tested against the allowlist before the request is made, and a redirect is tested again at every hop.